A developer building a code-review bot tidies each assistant message before storing it. The cleanup removes blocks that look blank and collects the remaining thinking at the top of the message. On Claude Opus 5.6, follow-up requests begin returning 400 errors.

Claude Opus 5.6 expects every thinking block back in its original position. Edited, reordered or partly dropped thinking blocks return a 400 error, so two kinds of block that look disposable have to stay:

- **Empty blocks.** `thinking` blocks on Claude Opus 5.6 are empty by default, and they still go back.
- **Progress updates.** These are the `thinking` blocks that hold text between tool calls.

The bot should store the assistant message exactly as the Messages API returned it and echo it unchanged with the tool results. Filtering for the review interface can happen on a separate display copy.